# Decision Guide: Which Anthropic Bot Should a Site Limit?

Anthropic divides its web access among three robots, ClaudeBot, Claude-User and Claude-SearchBot, so that website owners can tell the purposes apart and admit some robots while limiting others. Preferences go in robots.txt, the crawler instruction file in a site's top-level directory. The right choice depends on the goal.

**The concern is model training.** ClaudeBot is the robot to restrict. It is the one that gathers public web data for model development.

**The concern is Claude fetching pages for people who ask it questions.** Claude-User is the agent that Claude may use for those user-initiated requests. With Claude-User disabled, Anthropic's system does not retrieve the site's content to answer a query. The cost is a possible drop in the site's visibility for user-directed web search.

**The concern is search indexing.** Claude-SearchBot analyzes online content to make search responses more relevant and accurate for users. Turning it away prevents the site's content from being indexed for search optimization, and the site may then appear less often, or less accurately, in user search results.

**The concern is the amount of crawling, and access itself is welcome.** No block is needed. Anthropic supports Crawl-delay, a non-standard extension to robots.txt that limits crawling activity:

```
User-agent: ClaudeBot
Crawl-delay: 1
```

Consider a publisher that wants its future articles kept out of training data but still wants readers to find them through Claude. It would restrict ClaudeBot and leave both Claude-User and Claude-SearchBot enabled, because those two are the robots whose removal may reduce visibility in search.